**I'm on a detached HEAD with no branches at all, and Claude Code won't run `/code-review ultra`. How do I get past it?**

Give the checkout a branch. The error `Your checkout has no branches (detached HEAD only)` appears because Claude Code uploads your repository for an ultrareview as a git bundle, and a repository without branches or other refs can't be bundled. Create a branch at the commit you're currently on:

```bash
git checkout -b <name>
```

After that, rerun the review with `/code-review ultra`, or with the `claude ultrareview` subcommand if that's what you were using.